Cowork sessions running in cloud environments managed by Anthropic can be listed through the Claude Compliance API, across whichever organizations the calling key has permission to read. The API's term for such sessions is "remote sessions", as distinct from local sessions. A GET request to the following path, the "List remote sessions" endpoint, produces the listing:

```
GET /v1/compliance/apps/sessions/remote
```